A news publisher has moved to the Claude Enterprise plan so that editors can search a private photo archive from claude.ai. The developer behind the archive's Model Context Protocol (MCP) server sits down with the organization's Primary Owner, and they hunt through **Organization settings** for a switch to connect it. They find nothing.

What they need is an MCP tunnel, which adds a private MCP server as a custom connector, and the plan alone doesn't provide it. An organization can use tunnels only after it gets access. Anthropic turns them on separately for each organization, and nobody inside can enable them in claude.ai. The only route is to ask the Anthropic account team, including the organization ID from **Organization settings > Organization and access**. Once access is granted, members with the Owner or Primary Owner role see **Tunnels** in **Organization settings**.